"Memory" in the "+" menu controls whether a Claude Cowork task draws on the user's memory and adds to it. Turning "Memory" off makes the task run without doing either. Timing matters: open the "+" menu and switch the option off before starting the task, then describe the task as usual.